Finding opportunities for rebalancing and for tax loss harvesting is one task that advisors can carry out from Claude. Starting a rebalance session is another, and so is producing a client report on demand. All three appear in the Claude marketplace listing for the Black Diamond plugin, which connects Claude to the client, portfolio, and performance data held in Black Diamond.